Judgment, negotiation, and strategy are the parts of legal work that, in the account of an Anthropic customer case study, drew lawyers to the profession. The case study says lawyers can focus on those three things because they win back time once spent on contract drafting and review. That time comes from using Spellbook, a product whose Claude-powered agents spot issues and revise agreements in Microsoft Word.